"No silent supplement" is a rule in the privilege-log-review skill of Anthropic's litigation-legal plugin (claude-for-legal repository). It applies when the configured legal research tool, such as Westlaw, CourtListener, Trellis, Descrybe or a firm platform, returns few or no results for the forum's rule, waiver doctrine or local variant. In that case Claude is told to report what was found and stop. It may not fill the gap from web search or model knowledge without asking, because, in the skill's words, "A lawyer decides whether to accept lower-confidence sources; the skill does not decide for them."